**My agent has to click through a desktop app, run some shell commands and keep working notes. Does the Claude API already define tools for that sort of thing?**

It does. Anthropic publishes schemas for five common operations, known as Anthropic-schema tools:

| Tool | Operation |
|---|---|
| `computer` | Controls a desktop |
| `bash` | Runs shell commands |
| `memory` | Manages scratchpad memory |
| `text_editor` | Edits files |
| `browser` | Controls a browser |

Your three needs map to `computer`, `bash` and `memory`. Keep in mind that Anthropic supplies the schema and not the execution. All five are client-executed: Claude sends a `tool_use` block requesting the action, your application performs it, and you return the output in a `tool_result` block.